A pilot project at a translation agency has ended, and Oleander, the developer who set it up, wants to cut the link between its workspace and the sign-in rule it was attached to. In the Claude API's beta organization endpoints, Remove Federation Rule Workspace takes a workspace off a workload identity federation (WIF) rule. The request uses the `DELETE` method and names two things in its path, the rule as `{federation_rule_id}` and the workspace as `{workspace_id}`:

```
DELETE /v1/organizations/federation_rules/{federation_rule_id}/workspaces/{workspace_id}
```

Oleander fills in both IDs and authenticates with an OAuth access token that has the `org:admin` scope. The token can come from `ant auth login --scope org:admin` or from a WIF rule, and Admin API keys are not accepted.